**Train/test split for improving a Claude app against an eval: sort by baseline score, or what?**

Never by baseline score. In eval hill-climbing, where you repeatedly change a Claude-powered app and rerun a fixed eval, train is the slice whose transcripts are read to propose changes and test is the unread slice that gives the headline score. Draw that split at random, stratified by each case's first tag, `tags[0]`. Stratifying means the random draw is made within each `tags[0]` group, so both slices reflect the mix of groups. The baseline score, meaning what the unmodified app got on each case, should play no part in which slice a case lands in.